**An internal login server and an unauthenticated tool server: which gets tunneled?**

Take a network with three hosts: an MCP server protected by OAuth, the internal authorization server that it relies on, and an MCP server that asks for no sign-in. With a Claude Enterprise MCP tunnel, the first is eligible. The second must be reachable too, since it sits inside your network, and the same would hold for one whose source-IP allowlist blocks Anthropic. The third stays off the tunnel because it doesn't require OAuth. The first two therefore each receive a route in the tunnel stack's configs.